A museum's visitor-guide chatbot should condense talk about galleries already toured and leave the last three exchanges alone. Its developer has been hunting through request options for a setting that says how many exchanges to spare, and has found nothing.

That setting does not exist. In keep-tail compaction on the Claude API (beta, header `compact-2026-09-04`, on supported models such as `claude-haiku-5-5`), no parameter chooses the turns that survive word for word. The application decides by picking a cut point in its own history. Messages before the cut go into the compaction request and are summarized. Messages from the cut onward are held back and sent after the returned block.

With a Python list in which each turn is one `user` message and one reply, the cut is a slice:

```python
KEEP_TURNS = 3
split = -2 * KEEP_TURNS
older, recent = history[:split], history[split:]
```

Each tool call and its result must land on the same side of the cut.